The back-office merchant agent in anthropics/commerce-agents is defined once but runs three ways, on the Messages API, the Claude Agent SDK and Managed Agents, so the repository separates shared code from path-specific code. Path-specific code has its own directories: `runtime-messages-api/` and `runtime-agent-sdk/` carry the turn loops, while `managed-agents/` carries the hosted path's server. Whatever all three paths agree on goes into one place beside those directories, namely `merchant-agent/core`, which is the Python package named `merchant_agent`.